A team running a customer support chatbot built a checker that goes straight to signature math on each signed summary of Anthropic's access records. A reviewer asks how it knows the summary belongs to their organization.

The Access Transparency transparency log (beta, read through the Compliance API) answers this with the origin. Each organization has one log with a fixed origin string, and the first line of every checkpoint, the signed summary committing to all entries so far, is its origin line. The team derives the expected value from their organization UUID, for example:

```
axt.anthropic.com/25f6429a-3293-49bf-afed-cb312911554b
```

The verifier compares the checkpoint's first line with the derived origin byte for byte. If they differ, it rejects the checkpoint before doing anything else, signature checks included. Anthropic's open-source verifier `axt-verify` derives the origin from `--org` and rejects any checkpoint whose origin line differs.